Failures in an asynchronous Claude batch fall into two piles: requests that need correcting and requests that can be sent again unchanged. Validation errors, marked `"invalid_request_error"`, go in the first pile. Any other error type is handled as a server error and is safe to retry. For Message Batches API results of type `"errored"`, the TypeScript SDK exposes the deciding `type` on `result.result.error.error`.

```typescript
const fixFirst: string[] = [];
const retry: string[] = [];

for await (const result of await client.messages.batches.results(
  messageBatch.id,
)) {
  if (result.result.type !== "errored") continue;
  if (result.result.error.error.type === "invalid_request_error") {
    fixFirst.push(result.custom_id);
  } else {
    retry.push(result.custom_id);
  }
}
```